`disableSideloadFlags` is a Claude Code setting that rejects `--plugin-dir` and `--plugin-url` at startup. It also keeps mods that Claude writes during a session from loading; a mod is a plugin that runs code inside Claude Code. The setting reaches beyond plugins, since it rejects `--agents` and `--mcp-config` as well. In `managed-settings.json` it looks like this:

```json
{
  "disableSideloadFlags": true
}
```